Groups in the Model Context Protocol community need room to set their own scope, name their own leaders and choose their own deliverables without drifting apart on how decisions, membership tiers and escalation work. The solution keeps those process matters in rules shared by every group and leaves the group-specific choices to an individual charter. This separation of governance rules (Part 1) from the charter template (Part 2) is the structure of SEP-2149, the Final MCP process proposal created 2025-01-15.